Claude's vision capabilities depend heavily on prompt quality, and simple prompts often give poor results even when the image is clear. The Claude Academy course on Claude with Google Cloud's Vertex AI illustrates this with a photo of 12 marbles. The bare question "How many marbles are in this image?" might come back with an incorrect count of 13.